Three categories go on the Case Report Form (CRF) under this sample wording: concomitant prescription medications, over-the-counter medications and supplements. A medication counts as prescription when only a properly authorized or licensed clinician can prescribe it. Protocol writers may adapt this language to their own trial, since it is customizable example text from Section 6.5, Concomitant Therapy, of the NIH-FDA Phase 2 and 3 protocol template in the clinical-trial-protocol skill of Anthropic's anthropics/healthcare repository.